# What goes in and what comes out: five Claude workflows at IDC and its customers

Anthropic's October 28, 2026 article on IDC Research (IDC) describes several workflows that can be sorted by their input and their output.

## Illustrative customer uses of IDC Quanta

IDC Quanta is IDC's technology intelligence platform. It works wherever a customer already uses Claude, which includes Cowork, the Microsoft Office add-ins, and the Claude app on desktop and mobile.

- **An IT budget.** A CFO uploads next year's budget for comparison with IDC's forecast. Claude shows where the two differ and by how much, while the data remains private to the customer.
- **A purchasing question.** A CIO asks which procurement software vendors fit her architecture and requirements. The output is an Excel scorecard of the top three, drawn from IDC's procurement database and MarketScape research.

## Reported uses inside IDC

- **Research and internal files.** Product teams handed these to Cowork, which produced the first draft of a plan. The article said three-week planning sprints now took three days, and added that writing a new test to check that code works had dropped from days to about 20 minutes.
- **An export from the CRM (customer relationship management system).** The sales team ran a tool built with Claude that reads the export. Within minutes, each rep learns which of their deals have stalled and which are worth chasing.
- **Buyer personas and IDC's own research.** The content marketing team built an assistant in Claude that drafts much of its content and checks it against these two references. It also optimizes the drafts for search and AI answer engines (SEO/AEO). Editing, proofing and publishing stay with the team.